An event venue's booking assistant freezes quick availability checks while a manager ponders one deposit approval, and the prompt lingers after a colleague approves elsewhere. The Claude Managed Agents Python reference tool loop (`anthropic` 2.19.0+, Python 3.11+) answers calls side by side in an `asyncio.TaskGroup`, calling this after each streamed event:

```python
def update_tasks(group) -> None:
    steps = {(next_step(call), call.id): call for call in calls.values()}
    for key in tasks.keys() - steps.keys():
        tasks.pop(key).cancel()
    for (step, call_id), call in steps.items():
        if step and (step, call_id) not in tasks:
            tasks[step, call_id] = group.create_task(step(call))
```

`calls` holds tracked tool calls, and `next_step` returns the coroutine function a call needs (prompt for approval or run the tool), or `None`. The `tasks` dictionary uses (step, call ID) keys. When a call is allowed or closed, its prompt key disappears and that task is cancelled. Newly required steps, such as running an allowed custom tool, get fresh tasks.